**Writing a Python check that thinking outlives compaction. Can the summarize call skip the system prompt, and is storing only reply text fine?**

No to both. Kept thinking needs the same `system` on the compaction request, and thinking blocks must be sent back to be tested. Define settings once and pass them to every `client.beta.messages.create` call, compaction included:

```python
import anthropic
from anthropic.types.beta import BetaMessageParam, BetaThinkingConfigParam

client = anthropic.Anthropic()
MODEL = "claude-fable-5-1"
SYSTEM = "You help plan a recipe app's release. Keep answers short."
BETAS = ["compact-2026-09-04", "thinking-binding-controls-2026-08-01"]
THINKING: BetaThinkingConfigParam = {
    "type": "adaptive",
    "block_binding": {"prefix_mismatch_behavior": "error"},
}

history: list[BetaMessageParam] = [{"role": "user", "content": "List the main entities."}]
response = client.beta.messages.create(
    model=MODEL, max_tokens=8192, system=SYSTEM,
    betas=BETAS, thinking=THINKING, messages=history,
)
history.append({"role": "assistant", "content": response.content})
```

Appending the full `response.content` preserves its thinking blocks. Claude Fable 5.1 checks them against the conversation, and both headers are betas.